Five terminal tabs are open on Devon's laptop, each running Claude Code on a different freelance project. Every few minutes he clicks through all of them to see which one has finished and which one is sitting on a question for him.

The terminal itself can carry that information. Claude Code 2.1.295 (October 8, 2026) added support for the Program Status Protocol, also called OSC 7501. A terminal that implements the protocol can show which of three states Claude Code is in: working, waiting on the user, or done.

Both sides have to support it. Devon needs Claude Code 2.1.295 or later, which `claude --version` confirms, and a terminal that implements OSC 7501, because the status display comes from the terminal.